**Q: What does "platform modernization" mean when Anthropic talks about AI coding tools?**

A: Anthropic's Code Modernization Playbook uses the term for transforming legacy platforms into modern, scalable architectures with the help of agentic coding solutions. Two examples illustrate it. In the first, scheduled processing scripts are converted to serverless functions that scale automatically based on demand. In the second, on-premise systems migrate to Kubernetes clusters, which provide resilience through container orchestration. Platform modernization is one of four use cases that the playbook presents for tools like Claude Code, alongside language migration, architecture transformation and integration modernization.